Treating `invalid_request_error` as "our payload is malformed", an auction-catalog writer files a bug ticket each time it sees that type from `/v1/chat/completions`. The tickets pile up whenever an auction house's Claude organization can't be charged, and no payload is ever wrong.

On that endpoint, a refusal under Claude Platform OAuth linked billing (beta) carries `invalid_request_error` in `error.type`. The informative value sits in `error.code`, which holds the error type, such as `billing_error`, not a specific linked billing code. Match on the HTTP status together with `error.code`. The two `402` errors look alike there, as do the `403` errors, so work through the causes of every error that fits.

A `401` for an access token breaks the pattern. On both endpoints it has the `/v1/messages` form and comes with the `request-id` header.